**Calls that the agent's budget does not govern**

Sessions started or deleted by a script, and web fetches that no approval step saw, become possible in Claude Managed Agents (beta) once sandbox code can authenticate to the Claude API on its own. Such direct calls sit outside the agent's budget, approvals, and tool settings. They need a network path, which a `limited` environment provides only when `allowed_hosts` covers `api.anthropic.com`. They also need a Claude API key or Claude API access token, so keep both away from the agent, even in a vault.